**Shared prompt of the parallelization example**

The `prompt` argument of `parallel()`, the concurrent-call helper in the Claude Cookbook "Basic workflows" notebook (December 19, 2024, sample Python rather than production code), carries one instruction for all inputs. In the stakeholder example it is:

```python
"""Analyze how market changes will impact this stakeholder group.
    Provide specific impacts and recommended actions.
    Format with clear sections and priorities."""
```

This text is applied unchanged to Customers, Employees, Investors and Suppliers. Only the group description, added after the prompt by `f"{prompt}\nInput: {x}"`, changes from call to call.